Delete Skill Version is the Claude API endpoint that deletes one version of a skill. The HTTP method is DELETE, and the target is set by two path parameters: `skill_id` for the skill and `version` for the version to be deleted.

```
DELETE /v1/skills/{skill_id}/versions/{version}
```

Its path matches that of Get Skill Version, which uses GET to retrieve a version.